Excited by how fast Claude Code works, a freelance developer named Oskar launched eight instances on a client's online shop. By afternoon he had a pile of finished changes and was skimming them rather than reading them.

For parallel sessions in Claude Code, where each session is a full instance working a separate task in its own Git worktree, two or three is a sensible starting point. The practical ceiling is how many streams one person can review properly. Oskar's engineering job with several sessions is steering and reviewing all of them, so his skimming shows that he has passed his own ceiling. He drops back to two or three sessions and adds another only while his review is keeping up with what the sessions produce.